Long tool-heavy tasks on the Claude Messages API can use far more tokens in total than a developer wants to spend. One remedy is to tally how often the conversation has been summarized, treat that tally as an estimate of cumulative usage, and wind the work down gracefully when it reaches a chosen budget. The tally lives in the application. The checkpoint for inspecting it is the pause after each summary, which threshold compaction (`compact_20260112` edit, beta header `compact-2026-01-12`) provides through `pause_after_compaction`.